Museum audio guides are the product, and the small team behind them writes everything in Go. They plan a visitor question line where Claude looks up exhibit records by calling the team's own functions. A colleague remembers hearing about an Anthropic kit for building agents and asks whether they can pull it into the Go repository.

They cannot yet: the Agent SDK is not yet available for Go. What the team does have is the Claude API Go SDK, which supports the Claude API and tool use through `BetaToolRunner`. Tool use is the part of their plan in which Claude calls functions that the team supplies, so `BetaToolRunner` is the piece to build the exhibit lookup on. It is a beta capability of the Go SDK, which the team should note when planning the project.